**How to read category tags in the Powered by Claude directory**

The Powered by Claude page on claude.com tags each listed business with one or more categories. Three steps help in using them.

**Step 1: Start with the tag closest to the need.** For security work, the Cybersecurity tag covers the Arctic Wolf AI Security Assistant, which offers self-guided security insights within the Aurora Platform by combining that platform's data lake with expertise from Arctic Wolf's global SOCs (security operations centers). It also covers Hai, a coordinated team of AI agents from HackerOne that analyzes findings, prioritizes validated risk, generates guidance and mobilizes fixes. Under Data and analytics sits Databricks, a unified analytics platform for big data and machine learning. Business intelligence includes Dust, whose AI assistants for work automate workflows across business functions.

**Step 2: Expect some listings under more than one tag.** Cogent is tagged both Cybersecurity and Data and analytics. It calls itself the world's first AI Taskforce for enterprise cybersecurity teams and says the Vulnerability Management lifecycle is fully automated by its product.

**Step 3: Read the description as well as the tag.** Builder.io is tagged Creative content, yet its output is production-ready code generated from design using AI. This visual development platform integrates with Figma, any Git provider and a team's backend through MCP and native integrations, and it leverages Anthropic to help teams generate and edit UI components. Genspark is tagged Coding tools, although it is an all-in-one AI workspace with AI Slides, AI Sheets and AI Docs, and its stated vision is the 3-day workweek.